**Workflow logic handled at run time**

Complex multi-step processes can shrink to single operations when an AI agent handles the workflow logic dynamically during execution. The workflow automation company Tines offers this through agents that use reasoning and tool use, in workflows that are either fully or partially agentic, with Claude Sonnet as the model. According to Anthropic's case study, the capability shipped in late June 2025 as a tier 1 product named Agents.